Diego runs deployments for a small consultancy. A developer has handed him a compiled Windows meeting bot, and he needs to package it as a container image.

A template Dockerfile for Windows containers appears in the Windows Meeting SDK reference of the partner-built Zoom plugin. It starts from Windows Server Core (`ltsc2022`), downloads the Visual C++ Redistributable and installs it with `/install /quiet /norestart`, then copies the SDK folder, the Release executable and `config.json` into `C:\app`.

```dockerfile
# Use Windows Server Core
FROM mcr.microsoft.com/windows/servercore:ltsc2022

# Install Visual C++ Redistributables
ADD https://aka.ms/vs/17/release/vc_redist.x64.exe C:\vcredist.exe
RUN C:\vcredist.exe /install /quiet /norestart

# Copy your application
WORKDIR C:\app
COPY SDK C:\app\SDK
COPY x64\Release\YourApp.exe C:\app\
COPY config.json C:\app\

CMD ["C:\\app\\YourApp.exe"]
```

Diego swaps `YourApp.exe` for the bot's real file name in both places. The reference adds that Windows containers need a Windows-based Docker host.